To be safe, Lena ticked every folder when she added her mobile app's repository to a Claude project: images, old experiments, build output and all. Her actual task this week concerns the login screen alone, and she wonders whether the rest belongs there.

Claude's GitHub integration has a "Configure files" icon in projects that modifies which files and folders Claude analyzes, and it is meant to be used strategically. Lena should include the key files and directories that are central to her current task, here the login screen and the code it relies on, and avoid selecting files she doesn't need. There are two reasons. Leaving out unnecessary files keeps the content within token limits, and it maintains focus on the job. When her task changes, she can open "Configure files" again and adjust the selection.